Real-time local search data from Google Maps, from Apple Maps and from AI search platforms is what one Claude marketplace plugin says it puts within Claude's reach. The claim belongs to the plugin's listing, which covers both map-based search and AI search in a single sentence. The plugin making this offer is Local Falcon, billed as an "AI visibility and local search intelligence platform".